**Accept** is an extra button that Claude Platform organizations with legacy zero data retention (Legacy ZDR) click while attaching a customer-managed encryption key (CMEK) to a workspace. It accepts the data retention terms and comes after **Save**. These organizations have one other added action earlier on: after selecting the workspace on the Claude Console's Data retention page, they select **Standard data retention** so that **Encryption key** appears. Attaching the key can't be undone.